**Q: I'd like to start a conversation on Claude Fable 5.2 and continue it on an older Claude model. The thinking blocks carry over like any other history, don't they?**

They don't. Thinking blocks written by Claude Fable 5.2 or Claude Mythos 5.2 can't be read by any model released earlier. When you replay them to such a model, the Claude API drops them on that request, so the older model never receives them.

There is a prompt caching cost to know about as well. A dropped thinking block changes the messages cache from its position onward, with no cache-preserving alternative. In your plan the model switch already forces a full cache rebuild, because caches are scoped to one model.